`advisor`, `subagents` and `workflows`, the three settings under `multiagent.multiagent_20261001` in the Anthropic Terraform provider's `anthropic_beta_agent` data source, are not booleans. Each is an attributes object with two nested blocks, `disabled` and `enabled`. The `disabled` block of each setting has no attributes of its own. The data source retrieves a Claude Managed Agents agent, and these blocks are read-only.

```
multiagent.multiagent_20261001.advisor     disabled, enabled
multiagent.multiagent_20261001.subagents   disabled, enabled
multiagent.multiagent_20261001.workflows   disabled, enabled
```